Before wiring a bulk Claude job into his evening routine, a freelance translator who codes a little asks what the timestamps of a real run look like. He is curious how far off the expiry sits and how long a tiny test took.

The Message Batches API reports these times on the batch object as `created_at`, `ended_at` and `expires_at`. The Claude Cookbook batch processing example (October 8, 2024) recorded one run of four requests through the Anthropic Python SDK:

```
Created: 2024-10-08 00:46:30.694748+00:00
Ended: 2024-10-08 00:46:47.283392+00:00
Expires: 2024-10-09 00:46:30.694748+00:00
```

In that run, `expires_at` fell exactly 24 hours after `created_at`. The batch ended about 17 seconds after creation, and all four requests succeeded. Those figures describe a single small example. For his own job, he reads the same fields from `client.beta.messages.batches.retrieve(batch_id)`.